**The 30-day retention requirement across platforms**

The 30-day data retention requirement applies wherever Covered Models are offered. Those models are Claude Fable 5.2, 5.1 and 5, Claude Mythos 5.2, 5.1 and 5, and Claude Opus 5.6. Handling of the retained data differs by platform:

- **Claude API, including Claude Platform on AWS:** Anthropic handles the retained data.
- **Amazon Bedrock and Google Cloud's Agent Platform:** retained data stays within the cloud provider's environment, and each platform's documentation gives the enablement steps.